# Code review: a new cleanup script for MCP tunnels

A pull request for a brand-new service adds this call, which archives an MCP tunnel through the Claude Admin API's beta Archive Tunnel endpoint:

```bash
curl https://api.anthropic.com/v1/organizations/tunnels/$TUNNEL_ID/archive \
    -X POST \
    -H 'Content-Length: 0' \
    -H 'anthropic-version: 2026-10-21' \
    -H 'anthropic-beta: mcp-tunnels-2026-05-19' \
    -H "Authorization: Bearer $ANTHROPIC_API_KEY"
```

**Request shape: correct.** The endpoint takes a POST with no body, and the tunnel's ID travels in the path. The `mcp-tunnels-2026-05-19` beta header is the one that belongs to this endpoint.

**Choice of endpoint: blocking.** This path is deprecated. `/v1/tunnels` on the Claude API supersedes it, and it will be removed after a migration window. Because this service is a new integration, it should target `/v1/tunnels`, send `anthropic-beta: mcp-tunnels-2026-06-22`, and use a WIF token carrying the `workspace:manage_tunnels` scope.

**Retries: no concern for this call.** The author asked whether a scheduler that reruns the script could do harm. Repeating the request against a tunnel that is already archived has no effect, and the response still contains the tunnel. The first successful call is the one to guard, since archival cannot be reversed.

**Error handling: missing.** The script ignores failures. The deprecated endpoint may answer with any of the general HTTP errors, or with status 403 and `sandbox_egress_restricted` in the body's `error.details.error_code` field. Any code that still calls it should log that field together with the status.